When a Claude API request misses the tool, system and messages prompt caches although its tool definitions and system prompt are unchanged, the thinking configuration is one thing to check. On models that render that configuration ahead of the tools and system content, altering it invalidates all three caches. The messages cache is invalidated regardless of model whenever thinking parameters change.